Users of Claude Desktop on third-party (3P) sign in through their browser when the provider is the Claude API and the administrator has set up no static key and no credential helper. That flow is called **Sign in with Claude Console**. A firewall allowlist exported from the app's **Egress** section may be missing some of the hosts that the flow requires, and these still have to be allowed. The sign-in page itself comes from `platform.claude.com`, which the app doesn't contact for sign-in when a static key or credential helper exists.